**Plan review: a draft proposal for an eval hill-climb**

A developer asked Claude, through `/claude-api hillclimb`, to raise the eval score of a Claude-powered ticket-routing app. That workflow runs a fixed eval, reads the failures, edits the codebase and reruns. Suppose the draft plan read:

> "I'll tweak the prompt a little each round and see what helps."

*Missing parts.* No file should be touched until the user has said a clear yes to a plan with three pieces: a scope table, a decision about who applies the changes, and a short paragraph on how the loop will run. The draft offers only a vague version of the third.

*No boundaries.* The scope table has two columns, so one glance tells the user which files and knobs are in play:

| will change | won't touch |
|---|---|
| system prompt, tool descriptions, `effort` | grader, eval cases |

*No procedure.* A usable approach paragraph spells out a round. One example has a fresh analyzer read the train traces (transcripts of the cases used for iterating) and propose a single change. Claude applies it, reruns the full set and posts a status table. The paragraph also caps the run, for instance at 8 rounds.

*Changes too small.* "Tweak a little" invites edits whose effect disappears in the eval's noise floor, the score variation that appears without any real improvement. The example approach spends rounds only on changes large enough to show above it: a rewritten section or a new rule qualifies, and a reworded line does not.

*One lever only.* The draft stays with the prompt. In the example approach, early rounds move between tool descriptions, the system prompt and `effort` to locate the headroom.